**Worked example: a coach plans a staff session on AI**

A coach at an elementary school is asked to lead a session on AI fluency for the teachers there. She turns to Claude for K-12, the Claude Academy collection whose courses, guides, and classroom workflows are intended for coaches and district teams as well as K-12 teachers.

Her job is to lead training for colleagues, so the matching course is "AI Fluency for pK-12 Train the Trainer." She blocks out about 45 minutes for its 4 lessons. The course equips her with a workshop kit that is ready to run and is grounded in the 4D Framework.

She also wants to point the staff to an example of classroom use. The tutorial "Claude for Teachers in action" serves that purpose, because it shows an elementary school teacher reflecting on each day's lesson with Claude for Teachers and planning the next day's, on a schedule of the teacher's choosing.

After the session, one teacher asks how to develop his own skills further. The coach steers him away from the Train the Trainer course, since he has no plans to lead workshops, and recommends "AI Fluency for pK–12 educators," the 4D Framework course for educators building their own AI fluency.